A missing eval, meaning no eval, test suite or outcome check exists for a project's LLM calls, is reported prominently in a Claude API cost-optimization pass: without one, savings cannot be told apart from regressions. The pass does not stop. Free wins such as prompt caching and batch processing, which lower spend without lowering output quality, are still proposed. Every tradeoff lever (budgets, effort, model choice, multi-model architectures) is marked "needs an eval before applying", and the developer is asked what outcome check they can provide.